Suppose an administrator has attached an AWS KMS key to a Claude Platform workspace and wants to see Anthropic calling it. Those calls show up once the key, known in Claude as a customer-managed encryption key (CMEK), has taken effect. The place to look for them is on the cloud side, in the audit log of the cloud provider.